Halfway through building a garden-planning assistant, Mei starts writing a helper class. It would join the text fragments of a streamed reply, stitch together the pieces of input for her planting-calendar tool, and remember the token count. She is using Claude Opus 5.6 through the Claude API Python SDK.

The class is unnecessary. With the `messages.stream()` helper, the SDK assembles the text, the tool inputs and the usage, and `stream.get_final_message()` hands back all three in one message:

```python
with client.messages.stream(
    model="claude-opus-5-6",
    max_tokens=64000,
    tools=tools,
    messages=messages,
) as stream:
    response = stream.get_final_message()

tool_uses = [b for b in response.content if b.type == "tool_use"]
print(response.usage.output_tokens)
```

Here `tools` holds her tool definitions and `messages` the conversation. The low-level form differs: `messages.create()` with `stream=True` yields raw events and accumulates no final message.